**The stable Files namespace in each Anthropic SDK**

The stable namespace is the SDK entry point for standard Files API work such as uploading, listing, downloading and deleting. Its spelling follows the language:

| SDK | Stable namespace |
| --- | --- |
| Python, TypeScript, Ruby | `client.files` |
| C#, Go | `client.Files` |
| Java, Rust | `client.files()` |
| PHP | `$client->files` |

A Files feature that is still in beta is the exception. It goes through the beta namespace, with the feature's beta passed in.